A room at 22.5°C, humidity of 45%, a column at 30°C and a sample at 4°C are environmental conditions during a measurement. For the Allotrope Simple Model (ASM), the Field Classification Guide in Anthropic's bio-research plugin (instrument-data-to-allotrope skill) assigns them to `ambient-temperature`, `ambient-relative-humidity`, `compartment-temperature` and `sample-temperature` respectively, while it marks electrophoresis temperature as technique-specific. Conditions like these that affect measurement quality go either in technique-specific locations or in the `device-control-document`.